**A tailored summary that also draws on past reasoning**

A team using Claude Fable 5.2 wants summaries written to its own prompt and informed by what the model reasoned earlier. With threshold compaction, a custom prompt means that the earlier thinking is left out of the summarization on this and other preserved-thinking models. The summarizer of on-demand compaction, a Claude API beta named `compact-2026-09-04` whose availability should be checked first, reads that thinking every time. The custom prompt itself goes in server-side compaction's `instructions` parameter.